**Q: I keep seeing Claude Code call something named `ToolSearch` before it uses another tool. Is it searching the web for tools?**

No, web searches belong to a different tool, `WebSearch`. `ToolSearch` is a built-in Claude Code tool that searches for deferred tools and loads them. It does this work when the tool search feature is enabled. So the sequence you noticed is Claude finding a deferred tool with `ToolSearch`, loading it, and then calling it. With tool search enabled, `ToolSearch` has one more job: it handles the wait for MCP servers that are still connecting in the background, a task that falls to `WaitForMcpServers` when tool search is disabled.